**Changing the directory credential without interrupting sync**

Revoking a token in Claude for Government's directory provisioning settings takes effect at once, so it belongs at the end of a credential change. The old token can stay active while a tenant administrator creates a second one, switches the identity provider over to it, and checks that a sync goes through. Only then is the earlier token revoked. This outage-free rotation is possible because a tenant can hold more than one active SCIM secret token.